An internal operations console at a crowdfunding platform is gaining three panels: safety cases raised on the company's Claude use, a log of organization activity, and a list of the separate areas that teams work in. The developer reused the workspace-specific address from the chat feature, and the panels stay empty.

On Claude Models on Google Cloud (Anthropic managed), these panels map to the Safety Cases API (beta), the Activity Feed, and the workspace endpoints. All three use the base URL without the workspace, so she configures that address for them.

The safety panel has a further condition. Of the three predefined IAM roles, only `roles/claude.admin` allows Safety Cases API calls. She grants that role to the identity behind the panel, because neither of the other two predefined roles permits those calls.